Getting a prompt suggestion after every turn takes an explicit setting in the Claude Agent SDK for TypeScript from version 0.3.349:

```bash
CLAUDE_CODE_ENABLE_PROMPT_SUGGESTION=true
```

Without it, suggestions thin out once the user has taken no action for 8 consecutive turns. That reduction was a change made in 0.3.349 to the `promptSuggestions` feature.